**Disable a Claude Tag channel before removing it**

To prevent accidental removal of a Slack channel that is in use, Claude Tag requires the channel to be turned off first. Set `enabled` to `false` on the channel itself before calling the beta Claude API endpoint `DELETE /v1/organizations/claude_tag/slack_channels/{id}`. Reading the channel with `include_inherited=true` shows the value that counts. As long as that read returns `enabled` as `true`, Remove Slack Channel answers with status 400, and `error.details.error_code` in the body is `slack_channel_enabled`.